**The later safety sections of the clinical-trial-protocol template**

Anthropic's anthropics/healthcare GitHub repository contains a Claude Code skill called clinical-trial-protocol. One of its assets, `FDA-Clinical-Protocol-Template.md`, is a suggested format for Phase 2 and 3 trials funded by the National Institutes of Health (NIH) and conducted under an FDA Investigational New Drug (IND) or Investigational Device Exemption (IDE) application. After serious adverse event reporting in 8.3.6, the safety material continues with 8.3.7 Reporting Events to Participants, 8.3.8 Events of Special Interest, 8.3.9 Reporting of Pregnancy, and 8.4 Unanticipated Problems.

Section 8.3.7 concerns the people enrolled in the trial. The protocol describes how they will be informed about adverse events, serious adverse events and study-related results, on an individual or aggregate level. It also sets out plans for detecting and managing incidental findings associated with study procedures. Where none of this applies, 8.3.7 is noted as not applicable.

Section 8.3.9 is conditional in the same way. The template states that "Pregnancy is not an adverse event," and adds that some studies will require unique considerations if a pregnancy occurs during the study.

Section 8.4 introduces a separate category, the unanticipated problem (UP). According to 8.4.1, UP reporting applies to non-exempt human subjects research conducted or supported by the Department of Health and Human Services (HHS). An incident, experience or outcome that meets the UP definition generally warrants considering changes to the protocol or consent, in order to protect the safety, welfare or rights of participants or others. Other UPs may warrant corrective actions at a specific study site.

The skill's README cautions that the protocols it generates are preliminary and do not constitute official FDA or Institutional Review Board determination or approval.